Three volunteers maintain an open-source Claude Code plugin, and each has arranged their part differently. One groups scripts by language, another by purpose, and a third buries files many folders deep. Lena, who reviews every change, wants rules that make upkeep easier.

She turns to `component-patterns.md`, a reference in the plugin-structure skill of the plugin-dev plugin (GitHub repository anthropics/claude-plugins-official). Its maintainability recommendations are to use consistent patterns, meaning the same structure throughout the plugin; to minimize nesting so that directory depth stays manageable; and to use conventions by following community standards. Lena asks the group to agree on one way of grouping scripts, apply it everywhere, flatten the deeply nested folders, and stick to the conventions that other plugin authors already follow.